Claude Platform's telemetry destinations API offers five requests: create, list, update, delete and test. They apply to telemetry destinations, which OpenTelemetry API tracing depends on, and to the workspaces of those destinations. Every request field is specified in the reference, which belongs to the beta part of the API reference and is located at `https://platform.claude.com/docs/en/api/beta/organization/telemetry_destinations.md`.